# Decision guide: fix a Claude Code policy error yourself, or escalate?

Several Claude Code errors relate to managed settings, the settings an organization deploys, or to MCP server configuration. The message tells you who can act.

**You can fix it: a reserved MCP server name.** Claude Code keeps some names for itself, such as those of its built-in servers, and skips a server that uses one: `"workspace" is a reserved MCP server name and was not loaded`. Rename the server where you define it, say from `workspace` to `my-workspace`.

**Check yourself, then escalate: `MCP server <name> is blocked by enterprise managed policy`.** Your own configuration can be the cause, for instance a `deniedMcpServers` entry in `~/.claude/settings.json` or in the project's `.claude/settings.json`. Change or remove the blocking setting there. If neither file explains the block, ask your administrator which managed setting does.

**Let the message direct you: an `allowedProviders` refusal.** Follow the `To continue:` steps. The lines beginning `Admins:` are for administrators and identify the entry to add or the value to pin.

**Escalate: the default model is blocked at startup.** Personal settings files can't widen a managed `availableModels` or `deniedModels` list, so send the message on. The administrator adds a runnable model to `availableModels` or narrows the `deniedModels` entries that block every fallback.

**Escalate: `Managed settings document could not be parsed`.** Nothing in your own settings files causes or clears this one. The machine's administrator makes the named document parse as a JSON object or removes the file, profile or registry value. An empty `managed-settings.json` counts as `{}` and doesn't block launch.